All four admins of a karaoke-venue booking system see the same notice about an unloaded note, and one proposes removing sign-offs one by one until the faulty entry turns up.

A shared message fits one known cause on the Security posture page in claude.ai. The page loads all of an organization's comments together, so a single stored comment that cannot load gives every member "This attestation may have a comment that couldn't be loaded." A reload might not end it, and the page does not indicate which comment is responsible. Hunting by elimination is destructive: each clear deletes any comment on that attestation beyond recovery, ends it if it is still in effect, and might leave the message on every attestation. If a reload has not helped, the admins should contact their Anthropic account team.